**Code review: the ingestion path of a Pinecone-backed Claude assistant**

The Python below comes from the Claude Cookbook's February 2024 notebook on retrieval-augmented generation, where Claude answers questions from product descriptions stored as vectors in Pinecone. `pc` is the Pinecone client, `spec` its cloud and region setting, `vo` the Voyage AI client and `descriptions` the list of product texts.

```python
existing_indexes = [index_info["name"] for index_info in pc.list_indexes()]
if index_name not in existing_indexes:
    pc.create_index(index_name, dimension=1024, metric="dotproduct", spec=spec)
    while not pc.describe_index(index_name).status["ready"]:
        time.sleep(1)
index = pc.Index(index_name)

batch_size = 100
for i in tqdm(range(0, len(descriptions), batch_size)):
    i_end = min(len(descriptions), i + batch_size)
    descriptions_batch = descriptions[i:i_end]
    done = False
    while not done:
        try:
            res = vo.embed(descriptions_batch, model="voyage-2", input_type="document")
            done = True
        except Exception:
            sleep(5)
    embeds = [record for record in res.embeddings]
    ids_batch = [f"description_{idx}" for idx in range(i, i_end)]
    metadata_batch = [{"description": description} for description in descriptions_batch]
    to_upsert = list(zip(ids_batch, embeds, metadata_batch, strict=False))
    index.upsert(vectors=to_upsert)
```

**Existence check.** Creation is skipped when the name already appears in `pc.list_indexes()`. A newly created index is polled every second until its `ready` status is true, and only then does `pc.Index` connect.

**Batch size.** One hundred descriptions are embedded and inserted per pass, each marked `input_type="document"` because these are the stored texts.

**Retry loop.** Its purpose is to get past Voyage's `RateLimitError`; the limit was 300 requests per minute as of February 2024. The handler catches every `Exception` and has no attempt limit, so it repeats at five-second intervals until `vo.embed` succeeds.

**Record shape.** IDs are built from the position in the whole list, which keeps them unique across batches. The metadata dictionary holds the original text under `description`, and `zip` joins ID, vector and metadata before `index.upsert`.